# Worked example: pausing a Cowork project for three days

Mara's organization deploys Claude Desktop with its own model provider and has turned on the project coordinator. Both conditions are needed to pause a Cowork project. Her project has several threads, each a piece of Claude's work separate from the project's chat.

**Monday morning.** Mara opens the project's settings, chooses **Advanced**, and then **Pause project**. Claude stops its work in the project, and the scheduled tasks and reminders wait. At that moment, Claude in the project's chat happens to be writing to a thread.

**Thursday morning.** She chooses **Resume**, with these results:

1. A one-time task was due on Tuesday morning. Its time passed more than a day ago, so it is turned off instead of running late.
2. A reminder that Claude set in a thread was also due during the pause. It still comes, late.
3. A message that Mara sent from the project's page goes to Claude now.
4. Another message of hers, in one of the threads, never reached Claude. The project tells her about it so that she can send it again.
5. Claude in the project's chat learns that Monday's message to the thread didn't arrive, and it can send it again.

**The undelivered message in item 4.** Until Mara sends it again, deletes it, or writes something else, the reminders that Claude had already set for itself in that thread wait. A reminder that she asked for waits a day. She sends the message again, so Claude's own reminders in that thread no longer wait on it.